Every week a financial analyst and two colleagues lose hours assembling slides in the company's template. Their engineers already work with AI, and she asks whether a finance group could be the first outside engineering to try it.

That is the order Mercado Libre followed, according to Anthropic's case study on the Latin American e-commerce and financial technology company. After rolling out Claude Code to engineers, Mercado Libre extended Claude to non-engineering teams, and finance went first. Within a month, most of the finance team had adopted Claude Cowork. The method the case study describes matches the analyst's problem: the team used shared skills in Cowork to generate branded presentations in minutes. That work used to take several people hours a week.